A bookkeeper's vendor form is cramped: the city and postal code blanks nearly touch, and some lines are very short. She worries that text placed on this non-fillable PDF will collide or fail to fit, and she wonders whether anything catches that in advance.

The pdf skill in Anthropic's anthropics/skills repository includes `check_bounding_boxes.py`, which examines fields.json, the file that records the rectangles for each label and entry area. It checks for two problems. The first is intersecting bounding boxes, which would cause overlapping text. The second is entry boxes that are too small for the specified font size, such as the `font_size` in `"entry_text": {"text": "Smith", "font_size": 10}`. The command is:

`python scripts/check_bounding_boxes.py fields.json`

The skill's FORMS.md guide has Claude fix reported errors before filling.